**Known destinations versus unpredictable ones**

An agent that talks to two known services has a short, fixed list of destinations, while an agent following links to arbitrary sites has none that can be written down beforehand. Claude Managed Agents handles these cases through the environment's networking setting. For the first agent, allow exactly those destinations and nothing more, which is `limited` mode and the recommended starting point. Only the second agent justifies `unrestricted`. Leaving the setting out and accepting the API default is discouraged in both cases; state the mode yourself.